performance-analyzer, ui-reviewer and test-writer appear among the subagent recommendations of claude-automation-recommender, a skill in the claude-code-setup plugin of anthropics/claude-plugins-official. A subagent is a specialized reviewer or analyzer that Claude Code can run in parallel. performance-analyzer detects bottlenecks and is matched to performance-critical code. ui-reviewer carries out accessibility review and is matched to frontend-heavy codebases. test-writer generates tests and is matched to projects that need more tests.